**Q: What does the safe harbor note in the tax-season-organizer's quarterly summary tell the owner?**

A: It is a reminder about how total payments compare with the previous year's tax. The note asks the business owner to ensure that total payments meet 100% of prior-year tax, or 110% if AGI (adjusted gross income) exceeded USD 150k. The tax-season-organizer skill, part of Anthropic's Small Business plugin, places this note seventh among the eight sections of its estimated tax summary, after the quarterly payment and before the assumptions. Like the rest of the summary, it is prepared for an accountant's review, since the plugin does not provide tax advice.